# Briefing: How System Prompts Are Shaped in plugin-dev's Agent Template

**Subject.** `agent-creation-prompt.md`, titled "AI-Assisted Agent Generation Template", sits among the examples of the agent-development skill in the plugin-dev plugin (GitHub repository anthropics/claude-plugins-official). Its purpose is to generate agents for Claude Code plugins by using Claude with the agent creation system prompt. An agent's instructions arrive in a JSON field called `systemPrompt`.

**The general shape.** According to the template, a `systemPrompt` starts with "You are...". It then includes a "## When to invoke" section written as prose bullets, where every bullet gives a scenario name in bold and then describes it. "Your Core Responsibilities" comes next.

**The shape in practice.** The template's sample `code-quality-reviewer` agent opens with the role statement "You are an expert code quality reviewer specializing in identifying issues in software implementations." After "When to invoke" and "Your Core Responsibilities" it adds two more parts, "Review Process" and "Output Format".

**What the review process examines.** The sample prompt names four areas:

- Code quality, meaning duplication, complexity and clarity.
- Security, meaning the OWASP top 10 and input validation.
- Best practices, meaning error handling, logging and testing.
- Project-specific standards, drawn from CLAUDE.md.

**What the output format requires.** The sample agent is told to sort issues into three severities: critical ones must be fixed, major ones should be fixed, and minor ones are nice to fix. The review begins with a summary of 2-3 sentences, lists the issues by severity, and finishes with positive observations and an overall assessment. Every finding is to carry its file name and line number.